**Adding system context while the agent waits on my custom tool**

*My Claude Managed Agents session is paused for a tool result. Before the agent continues, I'd like to slip in a new constraint. Should I send the `system.message` first and the result after?*

Reverse the order, and put both in one request. While a session is idle with a `requires_action` stop reason, meaning tool events await your answer, a `system.message` must come after a tool result event in the same request. Sent alone, or paired with a `user.message`, it is rejected until you resolve the pending tool events.

Sessions with async tools are the exception: in this state they can accept a `user.message` followed by a `system.message`. In every case the agent's primary model must support mid-conversation system messages. Managed Agents is currently in beta.